A product manager drafting a brief for a coding agent wonders how much of the features and the look to describe. One example to study is the Canopy build plan, `prompts/canopy/BUILD_PLAN.md` in Anthropic's archived repository anthropics/riv2025-long-horizon-coding-agent-demo, which tells an autonomous coding agent what to build.

Its overview names the features first: a JIRA-like project management application with issues, sprints, Kanban boards, epics, dashboards and filtering. It then states what users do, which is create projects, manage backlogs, plan sprints, track issues on Kanban boards, and visualize progress through dashboards and reports. Appearance is covered too. The plan says the interface "should feel professional and polished, with a distinctive forest-inspired color palette that avoids typical AI-generated aesthetics." The stated purpose of Canopy is helping teams manage software projects with agile methodologies.